An administrator tightening Claude Code permissions for an organization may want two things: no session offering the bypass-permissions mode, and a limit on which of the developers' own permission rules (from user, project and local settings) take effect. The first comes from `"disableBypassPermissionsMode": "disable"`, nested in `permissions`. The second comes from `"allowManagedPermissionRulesOnly": true`, placed outside `permissions` at the root of `managed-settings.json`:

```json
{
  "permissions": { "disableBypassPermissionsMode": "disable" },
  "allowManagedPermissionRulesOnly": true
}
```